Databases, shares, tables and columns each have a tool named after them in one Claude marketplace integration: `list_databases`, `list_shares`, `list_tables` and `list_columns`. A fifth tool, `search_catalog`, follows them in the same tool list. All five belong to MotherDuck, which links an AI assistant to the data warehouse of the same name.